Package registries and code hosts can be the only network destinations open to the isolated cloud container in which a Claude Managed Agents agent runs its tools. That restriction comes from limited networking with package managers allowed, written in Terraform as:

```hcl
config = {
  cloud = {
    networking = {
      limited = {
        allow_package_managers = true
      }
    }
  }
}
```

The setting sits beside `name` and `description` in `anthropic_beta_environment`, a resource of the Anthropic Terraform provider, which is in beta.